**Which PHP SDK version knows a given Claude model**

Tomás maintains a recipe-translation service whose dependency on the Anthropic PHP SDK has been frozen at 0.45.0. His team wants to compare several newer Claude models, and he needs to know how far to upgrade.

Model support arrived in these September 2026 releases of the PHP SDK:

| Model | SDK version | Release date |
|---|---|---|
| `claude-fable-5-1` | 0.46.0 | 2026-09-01 |
| `claude-mythos-5-1` | 0.46.0 | 2026-09-01 |
| `claude-opus-5-5` | 0.51.0 | 2026-09-22 |
| `claude-sonnet-5-5` | 0.52.0 | 2026-09-28 |

One step up, to 0.46.0, brings SDK support for `claude-fable-5-1` and `claude-mythos-5-1`. Adding `claude-opus-5-5` to the comparison means 0.51.0. Since he wants all four, the earliest release that includes them is 0.52.0, where `claude-sonnet-5-5` was added.